A single priority, an indication of what to skip, and a measurable test make up the takeaway that Poptin promises to users of its marketing plugin. Poptin states the promise in its listing in the Claude marketplace on claude.com. The plugin it applies to is named Marketing Brain - SaaS, eCommerce & Sales.